**Which request gets the bigger limit?**

A home-renovation advice app keeps ordinary replies short with a small `max_tokens`. Its developer is adding compaction, the beta Claude API feature that summarizes long conversations, on Claude Opus 5.6 and asks whether every call now needs a larger limit.

That depends on how compaction is triggered.

- **On demand:** raise the limit on the request that asks for the summary, and write code to handle a missing summary.
- **At a token threshold:** raise it on every request that turns compaction on. A lower limit can leave the summary cut off or absent, and no error is returned.

Either way, use at least 16,000, or at least 64,000 with streaming at `xhigh` or `max` effort. With threshold compaction, the app's small limit cannot remain on any request that has compaction enabled.